# Four questions about the `inline-tools-2026-09-15` beta header

These answers cover the Claude Messages API beta for changing tools partway through a conversation. The header is accepted on the Claude API, Claude Platform on AWS, Claude Models on Google Cloud (Anthropic managed) and Microsoft Foundry, with models that support mid-conversation system messages, such as `claude-opus-5-6`.

**What does the header add beyond switching declared tools on and off?**

It lets a `tool_addition` block carry a complete tool definition (a definition "by value") where it would otherwise hold a name pointing into the `tools` array. The block travels in a `role: "system"` message appended to `messages`. This suits a tool that nobody knew about when the conversation began, or one whose schema is revised later.

**My code already sends `mid-conversation-tool-changes-2026-07-01`. Do I send both?**

No. Adding and removing tools by reference is included in `inline-tools-2026-09-15`, so that header is enough. Where a platform accepts both, choose `inline-tools-2026-09-15`.

**Does withdrawing a tool require its full definition?**

It does not. A `tool_removal` block continues to take a reference, even under this header:

```json
{
  "role": "system",
  "content": [
    {
      "type": "tool_removal",
      "tool": { "type": "tool_reference", "name": "get_weather" }
    }
  ]
}
```

Removal isn't permanent. Later in the conversation, the tool can be defined again or offered again with `tool_addition`.

**What if my client sends the same definition twice?**

A repeat that is identical to the first has no effect. A client that retries can therefore include the definition again without harm.